Once a candidate receives an offer letter that the business owner has not yet read, the mistake cannot be undone. That is the reasoning behind the hard rule of the DocuSign routing step in job-post-builder, a skill in Anthropic's Small Business plugin. Claude stops at "Save as draft", leaving the DocuSign envelope unsent, and Phase 6 goes no further without an explicit statement from the user covering two things: they have reviewed the envelope, and they want it to go out.